Tomasz handles accounts payable for a catering company. Each Monday he wants to know which bills fall due soon, whether there is enough money to cover them, and how the vendor orders stand. With the Payhawk plugin for Claude, finance teams can manage suppliers and purchase orders, and they can monitor budgets, balances and upcoming payments. Because the plugin brings Payhawk's spend management into Claude, Tomasz asks in plain language: first for upcoming payments, next for balances, then about a particular supplier or purchase order. The plugin needs an active Payhawk account, and according to Payhawk's marketplace listing any writes are limited to what Tomasz could already do in the Payhawk app.